The frozen arm and the single lever go together in each round of an eval-driven Claude cost search. Exactly one axis moves in a round, such as the prompt, the effort level or the model, and an arm is kept frozen. The purpose is attribution: any win or regression that the round shows can be traced to the one axis that changed.